Step 3 of the privilege-log-review skill, part of Anthropic's claude-for-legal litigation-legal plugin, looks for patterns across the whole privilege log. It checks for repeating issues that one decision can resolve, such as the same third party appearing on 50 entries; for over-designation; and for descriptions so vague that a court would order in camera review. Over-designation is surfaced for the attorney, but narrowing the log is the attorney's call, because under-designation waives privilege while over-designation is correctable.